**Q: Math lesson link is broken or the upload won't open. What does `k12-lesson-differentiation` do?**

Claude is instructed to surface the error clearly and ask for the lesson again. Under the math reference of this skill in Anthropic's k12-teacher-skills repository, an uploaded file that is unreadable on the first attempt leads to a request that the teacher re-share it. When a URL fetch fails or returns unusable content, Claude asks the teacher to paste the lesson text or upload the file. Both cases carry the same warning: "Do NOT silently fabricate a lesson." When the file or link does work, Claude is to read it first and then confirm five things: grade level, subject, standard, learning objective and lesson structure.